"Nothing billed" is the standing default for money in the `/claude-api latency-optimize` workflow. Other open decisions work differently: the workflow states a default and starts, so reading, fetching and profiling never wait on a reply. A run that spends Claude API money needs a yes. The request for approval comes after the user has answered the questions about restrictions, is priced on those answers, and ends the turn. A budget that the user named covers every run inside it and nothing beyond it.